A Claude Desktop session on an unrecognized model ID, such as a routing alias without `behavesAs`, can stop a turn without ever asking the LLM gateway for Claude's reply. This happens when the request to summarize the conversation for compaction fails, and it holds even if the provider would have taken the reply request. The turn stops with `Prompt is too long`.